Where does a request say which tools of a Model Context Protocol (MCP) server are turned on? For the MCP connector, a beta feature of the Claude Messages API, that choice and the settings for each tool go in the `tools` array, while `mcp_servers` holds the connection details. The entry in `tools` points at its server by name:

```json
{"type": "mcp_toolset", "mcp_server_name": "example-mcp"}
```

A server called `example-mcp` must be defined in `mcp_servers`, and the API validates that match. This entry is the MCPToolset.